**`no SKILL.md` and `invalid zip` in Claude for Microsoft 365 skill load records**

`no SKILL.md` is a `reason` in the `Bootstrap skill failed to load` OpenTelemetry warning record of the Claude for Microsoft 365 add-in. It means that an admin-provisioned skill's file, supplied through a bootstrap endpoint, is empty, or is a zip file with a missing or empty `SKILL.md`. The add-in checks two places for `SKILL.md`: the top of the zip file, and a single folder that holds everything in the zip file. The value `invalid zip` covers a file that starts like a zip file but that the add-in can't read as one.